Zero data retention and HIPAA readiness are both possible for one client-side Claude tool whose commands execute in the developer's own environment. The zero data retention eligibility carries an exception, since restrictions apply to Covered Models. Both statuses cover calls to `/v1/messages` that include the tool named `bash`. That tool is the bash tool, which has Claude name shell commands for the application to run and return as tool results.